**Q: If I drag our maintenance CSV into the chat, the scheduled Claude for Manufacturing skills will be able to use it from then on, won't they?**

They won't. A file dragged into the conversation, rather than landing in the export folder, is recorded in the profile's `### Export files` inventory with cadence **manual**. It works for a run that you start, but no scheduled skill can rely on it.

The inventory has one row per file, with the columns File pattern, What it is, System, Cadence and Covers. Files are identified in onboarding Step 3 and must be confirmed by the user; they are never accepted from inference alone. A manual row looks like this:

```markdown
| cmms_maintenance.csv | Maintenance work orders | CMMS (file) | manual | last 90 days |
```